A novelist uses a hosted editing agent through a Claude Project. Each follow-up seems to reach an agent with a blank slate, and she notices a fresh conversation is opened on every turn.

Her setup is the TypeScript MCP server for Claude Managed Agents from anthropics/claude-quickstarts (`managed-agents/mcp-server-typescript`). The server is stateless: `create_session` returns a `session_id`, and the frontend Claude, the one she types to, has to pass it to every later call. When every turn starts a new session, the frontend isn't threading `session_id`, and the quickstart's fix is to tighten the Project instructions. Its recommended instructions use `create_session` on the first user turn and then say:

> On later turns: `send_message` → `wait_for_idle`.